Records from a school's staff API are uneven: some people have no team, and some lack the flag that says whether the account is in use. The developer wants tidy output without a pile of `if` statements. The sample handler in the mcp-builder skill's Node/TypeScript guide, which Anthropic publishes in anthropics/skills for v1 of the MCP TypeScript SDK, shapes such results with two TypeScript patterns:

```typescript
users: users.map((user: any) => ({
  id: user.id,
  name: user.name,
  email: user.email,
  ...(user.team ? { team: user.team } : {}),
  active: user.active ?? true
})),
```

The first is a conditional spread: `...(user.team ? { team: user.team } : {})` adds the `team` field only when a team is present and spreads an empty object otherwise. The second is the `??` operator, which supplies a default, so `user.active ?? true` yields `true` when the API gives no value for `active`.